**Setting a scope or resource indicator for OAuth token refresh**

An OAuth refresh configuration on a vault credential can carry a scope for the refresh request and an OAuth resource indicator, though neither is required. Editing the resource indicator later has a cost: Terraform destroys the `anthropic_beta_vault_credential` and re-creates it. The Anthropic Terraform provider names these arguments `auth.mcp_oauth.refresh.scope` and `auth.mcp_oauth.refresh.resource`.

```terraform
# Inside auth.mcp_oauth.refresh
scope    = "example_scope"
resource = "example_resource_indicator" # changing this replaces the resource
```